`ANTHROPIC_API_KEY` holds an organization-scoped credential, and it should not be set on the worker host of a Claude Managed Agents self-hosted environment. The worker host is where the agent's tools execute, so setting the key there exposes it to agent tool calls. The beta control-plane endpoints for work `stats` and `stop` authenticate with `x-api-key`, which means you should call them from outside the worker host.